**The Pilot group example: `available` beats `required`**

A group installation setting on an organization-owned Claude Enterprise plugin stands in for the organization-wide value among that group's members; the two are never combined. Take a plugin set to `required` (installed, not removable) organization-wide while a group named Pilot holds `available` (installable on request). Pilot members get `available`, the weaker result. Graduating from pilot to the full organization takes two steps in the Plugins API: set the organization-wide value, then remove the group's setting.